`output_config.format` (JSON outputs) and `strict: true` on a tool (strict tool use) can each be used independently, or both can appear in the same Claude API request. The combination affects response handling. A model such as `claude-opus-5-6` might call the tool first, which yields a `tool_use` block, or it might respond with the JSON, which yields a `text` block. Code must check the type of every content block.